# Help desk questions: Claude Desktop sign-ins after a managed profile arrives

These answers apply to Claude Desktop on 3P with the Claude API, on devices where a managed profile (MDM profile, registry policy, or the root-owned file on Linux) now manages the configuration.

**A user set up the app on the "Use your Claude API account" screen. Does that setup still count?**
No. Any configuration saved by an earlier Claude API account sign-in is ignored while a profile manages the configuration.

**Our profile picks the Claude API but has no static key or credential helper. How do users authenticate?**
They sign in with Claude Console, and each user selects the Console organization that is billed for their usage.

**Does a user with an existing Claude Console sign-in have to start over?**
Selecting the Claude API in the profile doesn't force that. The user keeps the sign-in and the chosen organization until the app next asks them to sign in.

**How do we investigate a warning or refusal about the organization?**
Search for `forceLoginOrgUUID`, the key that lists allowed organization IDs, in `main.log` in the device's logs directory. Include numbered copies such as `main1.log`. Add the ID to the key if the warning names a Console organization that you allow. Any other Console sign-in warning calls for signing out and back in with a listed organization.

**A user switched organizations and old sessions vanished. Are they gone?**
They aren't deleted. Without `deploymentOrganizationUuid`, the app files sessions and other local data under the sign-in's organization, so earlier data can stop appearing. Setting that key now can hide earlier data in the same way.